Re-running a planning step does not always mean the plan is out of date. The code-modernization plugin compares file ages: an input more recent than the existing `MODERNIZATION_BRIEF.md` is reason enough to write the brief again, while a brief more recent than all of its inputs calls for a question to the user about what changed. The header of the brief records the input timestamps. This is the staleness rule in the `modernize-brief` command.